**Q: I sell on Etsy and I'd like to keep an eye on the shops I'm up against. Is there anything for Claude that does this?**

Yes. Competitor Shop Tracker for Etsy is a plugin in the Claude marketplace made for tracking competitor shops on Etsy. According to its listing, it lets a seller do four things. You can save shops to follow. You can see those shops' public sales, reviews and listing counts. You can look at their most viewed listings. You can also find tags that your own listing does not use yet. The plugin's marketplace page has an "Add to Claude" button, and the plugin includes the Makebox connector along with six skills for individual research tasks.